Vaults handle authentication in Claude Managed Agents, the beta Claude Platform product for running agent sessions. Their purpose is per-user credentials: the developer registers a given user's credentials when creating a session. Two details define the feature. The credentials are scoped to individual users, and session creation is the moment at which they are registered. Like the rest of Managed Agents, vaults are not eligible for HIPAA.